`Chart.register(window['chartjs-plugin-annotation'])` is the call that registers the Chart.js annotation plugin in the report template of S&P Global's earnings-preview-beta skill. The template flags it as critical: registration must happen before any charts are created. The plugin supplies the vertical lines at earnings dates on the annotated stock price chart. Authors filling in the template do not need to add the call, since it is already present in the script block:

```js
if (window['chartjs-plugin-annotation']) {
  Chart.register(window['chartjs-plugin-annotation']);
}
```